Priya, a backend engineer, has just cloned the anthropics/claude-quickstarts repository from GitHub and wants to change the code of its desktop-control sample. Before editing anything, she needs her machine prepared with the right Python packages and commit checks.

The Anthropic Computer Use Demo, the `computer-use-demo` project in that repository, begins its development workflow with one script:

```bash
./setup.sh
```

The script does three things. It configures a venv, which is a Python virtual environment that keeps a project's packages separate from the rest of the system. It installs the development dependencies. It also installs pre-commit hooks, which are checks that Git runs before a commit is recorded. Priya runs `./setup.sh` first, and then moves on to the Docker commands that start the demo.